Where the stray text or image sits decides how to repair a Claude Messages API request in which content precedes an async tool's late result (a follow-up `tool_result` for a call first answered as running). There are two candidates in `messages`. Content inside the late result's own `user` message calls for putting the `tool_result` blocks ahead of it. Content in a `user` message immediately before counts too, because consecutive `user` messages are merged, and it must go after the results or be dropped. Both placements return `` `tool_result` blocks must come before other content ``, a 400 error.